Running the same prompt twice through the eval gives slightly different cost figures for a fitness-coaching app on the Claude API, and its developer has been promoting any new prompt that lands lower than the last run. Small dips like that may be nothing but run-to-run wobble.

An eval-driven cost-reduction search handles this with the noise band, the spread the eval shows by chance. A prompt variant beats the incumbent, meaning the best prompt so far, only when its margin is larger than that band. A variant that is ahead but still inside the band counts as a miss. The misses also tell the developer when to quit: two in a row end the prompt rounds. One miss followed by a real win does not trigger the stop, though the separate cap of about 3-4 rounds per Claude model still applies.